The /chronology skill in the litigation-legal plugin of Anthropic's anthropics/claude-for-legal repository does not resolve contradictions between documents. If two documents say different things about when an event happened, the skill tells Claude to put both entries into the matter timeline with a flag. Deciding between them is counsel's call, and the skill notes that doing so may require a witness interview or further discovery.